Whether a file sits in a chat or in a project decides where the Compliance API can reveal its Microsoft Purview sensitivity label (beta, Claude Enterprise). A chat file's labels can appear in file metadata and in the `files` entries of chat messages. A project file never has a populated `purview_sensitivity_labels` in those two responses, where the field is left out or set to `null`, even though the file may really be labeled. The place that might show a project file's label is the Activity Feed.